**Code review notes: a Claude API tool loop with thinking turned on**

The change under review adds thinking to an agent that calls tools through the Claude API. A tool loop here means the repeated exchange in which Claude requests a tool, the application runs it, and the result goes back in the next request. Thinking works inside such a loop, but it brings rules of its own.

**Comment 1: history handling.** The loop rebuilds the conversation from text and tool calls only, dropping everything else. Thinking with tool use has rules about which blocks to send back, so this filter needs to be checked against them before merging.

**Comment 2: block kinds.** The response handler has a branch for thinking blocks and none for redacted thinking blocks. Either kind can appear in a Claude API response, so please account for the second one.

**Comment 3: mid-turn changes and tool choice.** The loop alters its settings between tool calls and also sets tool choice. Changes during a turn and tool choice are both covered by the thinking-with-tools rules, as is the question of where thinking appears. Verify each one against those rules.

**Comment 4: context and cache.** The token estimate ignores thinking, yet thinking counts against the context window. The agent also relies on the prompt cache, and certain changes invalidate that cache when thinking is involved. Confirm whether the setting changes flagged in comment 3 are among them.